Version history is not yet part of Claude Design, the feature for creating designs, interactive prototypes and one-pagers by chatting with Claude. Its absence is a known limitation. To explore a different direction without losing current work, tell Claude: "Save what we have and try a completely different approach." Claude saves the current project and confirms where it is saved, so earlier iterations can be referenced in the conversation.